`asset_library` is the single resource behind every Asset Library scope in the Zoom Contact Center API, according to the granular OAuth scopes reference in the Zoom plugin from Anthropic's knowledge-work-plugins repository. It has three scopes. `contact_center:read:asset_library:admin` covers listing or getting assets and asset categories. `contact_center:write:asset_library:admin` covers creating, updating or duplicating an asset, and creating or updating an asset category. `contact_center:delete:asset_library:admin` covers deleting an asset or an asset category. No update scope appears for this resource.